**What's lessons.md in Anthropic's Claude on-call setup?**

It is a markdown file that serves as a running log of every incident Anthropic's Continuous Integration (CI) team has resolved. Each record covers what happened, the root cause, the fix and the gotcha worth remembering. According to CI engineer Sachin Malhotra's August 18, 2026 article, the team's on-call Claude, built on Claude Tag, appends to `lessons.md` on its own, automatically. Every new investigation starts by reading the file, so Claude's first hypothesis starts from what has happened recently. If the same pattern shows up enough times, the team promotes it into the investigation skill, the instructions that guide the agents' troubleshooting.